An alert rule written by a developer at a music-lesson marketplace watches Google Cloud's audit trail and is meant to post in chat whenever a teammate edits storage settings for the internal support-drafting tool. A colleague adds a storage destination in the Claude Console, and the alert stays silent.

The rule isn't necessarily broken. On Claude Models on Google Cloud (Anthropic managed), Cloud Audit Logs leaves out some of the changes made on the Claude Console's Data retention page, where Enterprise Frontier Safeguards (in beta) is configured. The unrecorded changes are those to:

- storage destinations
- the policy for new workspaces
- a workspace's storage
- a workspace's key
- a workspace's Anthropic Human Review setting

An alert that depends on Cloud Audit Logs won't fire for any of these edits, so the team can't rely on it to notice them.